A data engineer at an exchange has a stack of exports that each contain just one sheet with the same name, so the tabs reveal nothing. He needs another way to sort them.

The tres-report-analyzer skill, in the TRES Finance plugin for Claude Code, identifies TRES exports with a single `raw_data` tab by their columns. COGS Lot columns mean Cost Breakdown. Rollup Parent TX Hash means Rollup Breakdown. About 8 columns including Sync Status mean ERP Post-Sync. A Price Source column means Asset Fiat Values. Purchase Date and Remaining Quantity mean Cost Basis Stack. Sub TX Index and Is Taxable mean Cost Basis Inventory. Wallet registry columns mean Organization Wallets, and basic transaction columns mean Transaction Ledger.

Reading the header row of each file gives him the report type, which determines the checks that the skill then applies.